**Q: Claude says "Your organization already has a connector with this URL" when I try to add our MCP server. Is the server broken?**

The message is about a duplicate: that URL has already been added as a connector. The similar message "You already have a connector with this URL" means the same thing. Look for the existing connector in your own connectors first. If it isn't there, ask an Owner to check Organization settings > Connectors. While you look, remember that a custom connector usually carries a "Custom" label, but one whose URL domain matches a Connectors Directory listing appears under that service's name and branding. If your goal was to change the connector's details, it has to be removed first and then re-added.